**Can a security review tool look for vulnerabilities with Claude Fable 5.1?**

Yes. Searching source code for vulnerabilities is allowed on Claude Fable 5.1, and mistaken blocks are rarer than they were with Claude Fable 5 at launch. A tool built on the Claude API should still expect an occasional legitimate request to be stopped by the model's safety classifiers. Such a blocked request is recognizable by this value in the response:

```text
stop_reason: "refusal"
```